**Q: I always read a 400 as "my request is malformed." Does that hold for Claude structured outputs on Amazon Bedrock?**

Not always. On Amazon Bedrock, a response that can't be made to match your schema surfaces as an error. The Claude API reports the same event as a 200 with `stop_reason: "schema_enforcement_failed"` on models later than Claude 5.5, but Bedrock returns a 400 instead. For JSON outputs, the message says "the response could not be completed to match the schema." That wording points to an enforcement failure in the response. If you stream on Bedrock, the stream ends with an error, and that error might not give the reason, so matching on the message text won't catch every case.